A transcript download paused over a weekend can't pick up where it stopped. Cursors for a walk through a local session (a Claude session on a user's machine) last 24 hours from that walk's first page. Start over with no `page` parameter; the fresh walk follows the retention boundary now in effect. Sending the stale cursor gets a 400 from the Claude Compliance API local session messages endpoint (Claude Enterprise only), as does a cursor belonging to a different session or a different `order`.